`messages.append({"role": "assistant", "content": response.content})` is the simplest way, in the Python SDK, to hand a `compaction` block back to the Claude Messages API. That block is the summary of older context produced by threshold compaction (beta `compact-2026-01-12`, edit type `compact_20260112`). Passing it back on subsequent requests is required: the conversation continues with the shortened prompt only if the block is there. Appending the whole content list stores the block together with the rest of the reply.

```python
# After receiving a response with a compaction block
messages.append({"role": "assistant", "content": response.content})
```